**What does the Customer.io connector for Claude actually do?**

It connects Claude to your Customer.io accounts and workspaces with read, write, and delete access, and you grant that access through OAuth sign-in. The connector is listed in the Claude marketplace, which describes its purpose as creating automations, segments, and emails, analyzing campaign performance, and managing customer data in your Customer.io workspace. Because the access covers writing and deleting as well as reading, Claude can change things in the workspace in addition to reporting on them. You could ask it how a campaign performed, for instance, and also have it build a segment or create an email.